**Checking and changing who has access to a shared Claude project**

*A teammate moved to another group. Where do I see who's still in my project, and how do I take him out?*

The project's sharing menu handles both. For a classic Claude project shared on a Team or Enterprise plan, that menu lists all current members along with their permission levels, "Can view" or "Can edit." To change what someone can do, open the sharing menu and select a new role for that member. To take someone out, the project creator clicks the member's current role and selects "Remove access." Since you created this project, you can do that for your teammate.